No Microsoft Graph permissions are requested by `anthropic-cmek-client-us`, the Anthropic application involved in Claude's customer-managed encryption keys (CMEK) on Azure Key Vault. Its access to your key comes from an Azure role assignment, which allows two things: viewing the metadata of the key, and wrapping and unwrapping other keys with it. The role to pick for this is **Key Vault Crypto Service Encryption User**.